A nursing student hears that Claude can search clinical studies and asks whether it could also show her the records of individual patients from a trial that she is reading about. She is curious, too, about what happens to the searches she types.

Claude's PubMed connector, which links Claude to the PubMed database maintained by the U.S. National Library of Medicine, accesses only publicly available research articles. No personal health information or patient data is accessible through it, so individual patient records are out of reach. What she can get is the published material: abstracts, metadata such as authors and publication dates, and full text for articles in PubMed Central.

Her search queries are used only to retrieve relevant articles. All of the data that comes back is from official NCBI sources.